**Which fields describe a federation issuer in the Claude API response?**

I'm mapping the Get Federation Issuer response into my own data structure and want the main field names.

**Answer:** The beta endpoint `GET /v1/organizations/federation_issuers/{federation_issuer_id}` returns a `BetaFederationIssuer` object, representing a registered external OIDC identity provider. Its `type` is `"federation_issuer"`, and it includes:

- `id`
- `name`
- `issuer_url`
- `jwks`
- `check_jti`
- `max_jwt_lifetime_seconds`
- `jwks_polling_disabled_at`
- `poll_status`

In the example response, `jwks` and `poll_status` are nested objects, `check_jti` is `true`, and `max_jwt_lifetime_seconds` is `0`. Timestamp and actor fields such as `created_at` appear too. The call requires an `org:admin`-scoped OAuth access token, not an Admin API key.